**First agent project here. Halfway through a session I need Claude to learn about a tool that didn't exist at the start. Do I have to touch the earlier request setup?**

A beta offers another route. `inline-tools-2026-09-15` lets a request define a tool inside a message. Under preserved thinking, where the API checks that the conversation before a replayed `thinking` block is unchanged, this is an append-only form: the definition is added to the conversation instead of altering what came before. The beta is documented for four platforms: the Claude API, Claude Platform on AWS, Claude Models on Google Cloud (Anthropic managed) and Microsoft Foundry. Claude in Amazon Bedrock (`bedrock-mantle`) and Google Cloud Vertex AI are not among them.